A data analyst installs a plugin on her laptop with the `/plugin` command, then wonders why a listing that Claude produces does not mention it. The explanation lies in what the `ListPlugins` tool in Claude Code covers. That tool lists the plugins enabled on the user's claude.ai account. It does not list plugins installed locally with `/plugin`. Claude Code 2.1.275 improved the `ListPlugins` tool description, the text that tells Claude what a tool does, so that Claude knows this difference. For the analyst, absence from the `ListPlugins` result says nothing about whether her local install worked, because a plugin installed locally with `/plugin` falls outside what the tool reports.